The synthesize-research skill, part of the product-management plugin in Anthropic's knowledge-work-plugins GitHub repository, describes a "qual-quant feedback loop" with three steps. Qualitative methods such as interviews and observation come first: they reveal what is happening and why, and they generate hypotheses. Quantitative methods such as surveys and analytics follow, revealing how much and how many and testing those hypotheses at scale. The third step is a qualitative deep-dive, in which the researcher returns to qualitative methods to understand any unexpected quantitative findings.